At a dental practice, the receptionist wants to click a patient's name to ring them or send a reminder text. Lena, the developer who maintains the scheduling app, has the Zoom dialer loaded and configured and now needs to know what to send and what comes back.

This is the Engage stage of the Zoom Phone lifecycle in the phone skill of the partner-built Zoom plugin for Claude, part of Anthropic's knowledge-work-plugins repository. It follows the initialization of Smart Embed, the embedded Zoom Phone iframe. Calls and SMS are started via `zp-make-call` or `zp-input-sms`. In return the app receives events: the `zp-call-*` events, `zp-sms-log-event`, and optional AI, contact and notes events. Lena connects her call button to `zp-make-call` and her text button to `zp-input-sms`, and writes handlers for the incoming events.